The test of a good conversation summary is whether a new context window can carry on from it: no work done twice, and no need for anyone to restate the relevant constraints or context. For Claude Fable 5.1 conversations compacted (condensed into a summary) by the application itself, the recommended prompt states exactly that aim. It opens like this:

```text
Summarize the transcript inside <summary></summary> tags.
```

This is the client-side compaction prompt, meant for harnesses that summarize history in their own code.